The account managers at a meeting-summary company have drafted an announcement telling qualifying clients that their requests to Claude now have zero data retention (ZDR). Engineering has matched clients against Anthropic's eligibility list but hasn't changed any routing. The lead developer is asked whether the email can go out.

It has to wait. After ZDR access is confirmed on, the developer marks each eligible end customer on their user profile, and only afterward moves their traffic to the workspace with ZDR. Marking comes before the move.

An end customer may be told that ZDR applies only when all four of these are true:

1. Access is on.
2. Their eligibility has been recorded.
3. They have been marked as eligible.
4. Their traffic has been moved.

A list match by itself doesn't turn ZDR on, so the announcement follows the last step for each client.